Emergent uses Claude for autonomous debugging in its app-building platform: Claude analyzes stack traces, identifies root causes and implements fixes without human intervention. Anthropic's case study, which does not name a Claude version, adds two further roles. Claude uses its vision capabilities to verify user interface (UI) functionality through visual testing, and it makes architecture decisions, selecting appropriate tech stacks and implementing design patterns.